Meridian Connector for Xero lets an accounting firm turn its procedures into reusable checklists, according to its listing in the Claude plugin marketplace. An agent then carries out the checklist steps in the client's books. The listing says this leaves the accounting team able to focus on three things: reviewing the work, resolving exceptions and advising clients.